# Doing the byte math on Inference hooks file limits

File checks (beta) in Inference hooks send a Claude Enterprise organization's AI security server a file frame, a request describing an upload, for each covered file. **Largest file size (MB)** sets the limit, and it counts 1 MB as 1,048,576 bytes.

Take a limit of 20, which equals 20,971,520 bytes, with **Check files** on and enforcement active.

| Covered file | Against the limit | **Block (default)** | **Allow with no check** |
| --- | --- | --- | --- |
| 20,500,000 bytes | Under | Frame sent, verdict awaited | Frame sent, verdict awaited |
| 21,000,000 bytes | Over | Refused | Passes, no frame sent |

The last two columns are the choices under **Files over the limit**. The refusal has exceptions: shadow mode, where nothing is blocked, files outside the rollout percentage, and cases that a file check doesn't cover. With **Allow with no check**, a member can avoid inspection by enlarging a file past 20,971,520 bytes.

The field takes whole numbers from 1 to 30, so 20.5 and 40 are both invalid. Its default is also its ceiling: 30, or 31,457,280 bytes. Turning **Check files** off removes the limit altogether.

One reason to lower the number is **Send file content**. That switch is off by default and available only while **Check files** is on. It places the whole file in the frame wherever the upload route can send it, and the whole file can include parts that the app never displays. Use it only when the server needs the bytes and accepts request bodies up to 64 MiB, or reduce **Largest file size (MB)** until the frames fit what the server accepts.